**`session.status_idled` and webhooks in Claude Managed Agents**

`session.status_idled` is a Claude Managed Agents webhook event signalling that the agent is either done or waiting on a tool result. A webhook registered in the Console to fire on it lets a production server drive human-in-the-loop work, where a person reviews something before the agent proceeds, without holding a long-lived HTTP connection open the whole time. Managed Agents also has a `session.budget_reached` webhook.